"I never turned this on," writes the developer of a city parking finder in a bug ticket. A driver asked about garage space and street-sweeping times, and the log shows `claude-opus-5-6` requesting both lookups in a single Claude API response.

The log shows default behavior, called parallel tool use. With no extra setting, `claude-opus-5-6` may call multiple tools in one response. That response has a `stop_reason` of `tool_use` and can contain several `tool_use` blocks, each one a separate tool request. The parking app should therefore collect every `tool_use` block in the turn instead of assuming there is one. It then returns one `tool_result` block for each, all together in the next user message and matched by `tool_use_id`.

Parallel tool use can also be disabled if an application needs that.